Two pieces of evidence show that an eval of a Claude API agent really depends on its instruction file. First, removing the file lowers the score. Second, restoring it leaves visible signs in the run transcripts that the file is in use. The same pair of checks applies when the component is a tool or a memory store. This disable-then-enable procedure is an ablation test, and its purpose is to confirm that the eval responds to the component you want to improve.